**Tunnel move: add an install, then remove the old one**

A tunnel move in Claude Enterprise relocates an MCP tunnel to a different cluster or host in two stages. First, add an install of the tunnel stack at the new location, either by deploying the Helm chart in a cluster or by adding a Docker Compose host. Second, remove the old install. While both exist they count together toward the limit of three tunnel clients across all installs, one for each pod or host.